Sites can open already signed in within the Claude desktop app's built-in browser when users carry over cookies and site data from another browser on the same computer. Team and Enterprise plans allow this by default, with one exception: an organization that has enabled HIPAA goes without it until an owner enables it. The feature is called cookie import.